**Create Bundle Credential and Create Bundle Domain: sending a request again**

Create Bundle Credential and Create Bundle Domain are two endpoints of the Claude Tag beta organization API. The first adds a credential to a Bundle, and the second allows or blocks requests in sessions that can use the Bundle.

```
POST /v1/organizations/claude_tag/bundles/{bundle_id}/credentials
POST /v1/organizations/claude_tag/bundles/{bundle_id}/domains
```

Either request can be sent again after a timeout or a 5xx error. The repeated request returns 409 if the credential or the Bundle Domain was already stored.